# Visual tokens: how image size becomes cost on Claude

Claude models process an image as a grid of patches rather than as individual pixels. Each patch covers 28×28 pixels and is called a visual token. Dividing width and height by 28, rounding each up, and multiplying gives the cost: `⌈width / 28⌉ × ⌈height / 28⌉`. A 200x200 px image needs 64 visual tokens, while 1000x1000 px needs 1,296.

The formula applies to the size actually processed. Every model has a long-edge limit and a visual-token limit. An ordinary image that breaks either one is scaled down first, proportions preserved, to the largest size that satisfies both. Token cost per image is therefore capped.

Where the cap falls depends on the resolution tier. Claude 4.7 and later models are high-resolution, and the rest are standard. A 1920x1080 px image becomes 1456x819 px and 1,560 tokens on the standard tier, yet passes through the high-resolution tier unresized at 2,691 tokens. At 3840x2160 px, the high-resolution tier also downsizes, to 2576x1449 px and 4,784 tokens. The gap between tiers can reach roughly threefold.

Dollar cost is the token count times the model's per-token input price. One thousand 1000x1000 px images run about $1.30 USD on Claude Haiku 4.5, a standard-tier model priced at $1 USD per million input tokens. On Claude Opus 5.6, a high-resolution model at $4 USD per million, they run about $5.18 USD, and a thousand 3840x2160 px images run about $19.14 USD.

Downsampling before sending is the developer's control over this cost. Extra fidelity helps with dense documents, screenshot understanding and computer use. Tasks that do not need it can use smaller images. Resizing ahead of upload also keeps latency low and makes coordinate-based workflows simpler.